# How to keep an srt-proxy decider alive and detect its death

srt-proxy, the standalone HTTP proxy of Anthropic's Sandbox Runtime, forwards a request only when the decider allows it. The decider is a separate process run by the embedding host, the program that starts the proxy and hands it its file descriptors. These steps apply to whoever writes the decider and the host.

1. **Read frames from the proxy promptly.** srt-proxy writes frames to the decider's stream, and about 117 MiB of them may be written but unread. Past that amount, the proxy counts the decider as dead.

2. **Size body requests with the budget in mind.** The decider asks for a request body with `need_body` and a `max` size. The proxy holds up to 64 MiB of such bodies at one time. A body is counted at its Content-Length, or else at `max`, so a large `max` on a request without that header uses more of the budget.

3. **Expect refusal, not waiting, when the budget is full.** A `need_body` that would push the held bodies past 64 MiB is refused with status 503 and the code `decider_unavailable`. No queue holds it for later.

4. **Plan for the proxy to exit.** When the decider dies, every pending request is answered with 503 and srt-proxy exits.

5. **Watch three signals in the host.** The host notices the failure through the proxy's exit, through its own end of the decider stream (`--decider-fd`, or `--decider-in` and `--decider-out`), and through its own end of the lifeline, the pipe whose read end is passed with `--lifeline-fd`.